The Meeting SDK macOS 5-Minute Preflight Runbook, included in the partner-built Zoom plugin in anthropics/knowledge-work-plugins, has a fast decision tree with a branch for "UI loads but cannot join". For a Zoom Meeting SDK macOS app with that symptom, the runbook points to a wrong role, ZAK or password field, or to invalid meeting data. The ZAK is the credential that the runbook lists for host start flows when needed.